A knowledge-work application may supply tools to Claude Opus 4.8 and see them called less often than its developer planned. The cause is the model's inclination to reason instead of calling tools, which usually leads to better outcomes. When more tool activity is still wanted, turning up one setting helps, particularly for knowledge work. That setting is effort, the parameter that trades token spend, speed and cost against Claude's intelligence.